The `general` skill in the Zoom plugin for Claude acts as the routing hub for cross-product intent selection, meaning the selection of which Zoom product a request calls for. The plugin is a partner-built entry in Anthropic's knowledge-work-plugins repository. The skill's preflight runbook, under its first step, "Confirm Integration Surface", says to use `general` in this role and to confirm that each use-case links to the correct product skill chain.